**Q: I assumed Claude Code artifacts only accept UTF-8 source files. Mine failed with an error naming UTF-16, yet it tells me to rewrite as UTF-8. Is that a bug?**

That's expected behavior. When publishing an artifact, Claude Code decodes the source file as UTF-8, with one exception: a file that starts with a little-endian UTF-16 byte-order mark is decoded as UTF-16. Your file evidently begins with that mark.

If such a file then fails to decode, the error names `UTF-16` in place of UTF-8, and the instruction stays the same: rewrite the file as UTF-8, then publish again. The refusal happens before any upload, so nothing was published.